Building a request URL for Zoom partner accounts, quotes, orders or invoices takes two pieces: a base URL and a path that starts with `/commerce/`. Listing quotes, for example, combines them like this:

```
GET https://api.zoom.us/v2/commerce/quotes
```

The first piece, `https://api.zoom.us/v2`, is the base URL that the Zoom plugin's Commerce reference in anthropics/knowledge-work-plugins gives for the Zoom Commerce API.